The Content Cadence Guidelines in the campaign-plan skill of Anthropic's marketing plugin set publishing frequency for five content types. Blogs get 1-4 posts per week, depending on team size and goals. Email newsletters go out weekly or bi-weekly for most audiences. Social media gets 3-7 posts per week per platform, a range that varies by platform. Paid campaigns run continuously during the campaign window, with creative refreshes every 2-4 weeks. Webinars are monthly or quarterly, depending on resources.